**Will Claude Desktop run on my older machines? One is a Mac on macOS 12, one runs Windows 10, and one is an ARM box with Debian 12.**

Two of the three qualify. These are the system requirements for Claude Desktop:

- **macOS:** macOS 13 (Ventura) or higher
- **Windows:** Windows 10 or higher
- **Linux (beta):** Ubuntu 22.04 LTS or later, or Debian 12 (bookworm) or later, on x64 or arm64

Your Windows 10 computer meets the minimum, and so does the Debian 12 machine, provided its architecture is arm64. The Mac falls short, because macOS 12 is below the macOS 13 (Ventura) minimum.